An agent that used to announce its plan first on Claude Opus 5.5 may go straight to tool calls on Claude Opus 5.6. Its writing is also tighter, and on research tasks it can read more. These shifts are the reason to revisit prompts, with Prompting Claude Opus 5.6 as the guide for steering them. Instructions written for Claude Sonnet 5, or for Claude Opus 4.1, 4.5, 4.6, 4.7, 4.8, or 5, need a second comparison, this time with the prompting guidance for Claude Opus 5.5.